Andre, a product manager, runs the same release-notes action from his Claude plugin every Friday in Cowork. This week he's in a claude.ai chat and can't find a separate place for such actions.

He has been using a command, which is a named action that a plugin contains. Commands work in chat, Cowork, and Claude Code, but they're reached differently. In Cowork and Claude Code, he runs one by typing the plugin's name and the command's name in this form:

```
/plugin-name:command
```

Chat treats it another way: there a command loads as a skill, meaning instructions Claude follows for a task. Andre types `/` in the message box, and the plugin's commands appear in the same menu as his skills, where he selects the release-notes one.